**Skill version activity types in the compliance feed**

`platform_skill_version_created`, `platform_skill_version_deleted` and `platform_skill_version_content_downloaded` are activity types in `GET /v1/compliance/activities`, part of the Claude Compliance API. They audit versions of skills managed with the Skills API:

- `platform_skill_version_created` is logged for a version created via `POST /v1/skills/{skill_id}/versions`.
- `platform_skill_version_deleted` is logged for a version deleted via `DELETE /v1/skills/{skill_id}/versions/{version}`.
- `platform_skill_version_content_downloaded` is logged when a version's content is downloaded through the Skills API.